Oldest dropped first is the order Claude Code follows when a session has used more procedural workflows than it can restore after compacting the conversation. The cap is one token budget that all of them share. This compaction behavior applies to invoked skills, the `.claude/skills/` entries whose bodies were loaded earlier in the session.